**Q: Looking for one Python function that hands me a Claude Managed Agents (beta) session's past and live events as a single iterator, with no repeats.**

A generator does it. The session's SSE stream has no replay, so this one overlaps the stream with a history fetch and deduplicates by event ID:

```python
def connect_with_consolidation(client, session_id):
    stream = client.beta.sessions.events.stream(session_id=session_id)
    history = client.beta.sessions.events.list(session_id=session_id)
    seen = set()
    for ev in history:
        if not ev.processed_at:
            continue
        seen.add(ev.id)
        yield ev
    for ev in stream:
        if ev.id not in seen:
            seen.add(ev.id)
            yield ev
```

The stream opens before the history is listed, and history is yielded first. The `processed_at` check passes over events that are still queued, which the stream sends after they are processed. Call the function on every connect and reconnect.